A research software engineer has just set up a GPU workstation for her lab, and one of the structure programs dies the moment it launches. The lab uses Binder Gauntlet, the miniprotein binder-design skill in anthropics/life-sciences. Its guide covers a generator or predictor that crashes on start or that Claude cannot find, and names three likely causes: the tool is not on the path, its weights are missing, or an expected scratch-directory or environment variable is unset.

The fix goes in `TOOLS.md`, the file that tells Claude how to call each tool on the machine. She writes in the exact working command and any environment variables. She then has the setup tool check run each tool's smallest example before the real session. The guide's reason is that Claude can usually work around failures that reach a log, but cannot work around silent ones.